An operations lead at a coding-assistant vendor has a calendar reminder to open an S3 bucket every Monday and look for anything awaiting review. The vendor serves Claude to enterprise clients through Amazon Bedrock and holds the storage for their retained conversations. She worries about items that arrive on a Tuesday and sit unseen.

Her bucket belongs to Enterprise Frontier Safeguards (EFS), which keeps retained prompts and responses in customer-controlled storage. Under EFS on Amazon Bedrock, whoever holds an end customer's bucket and KMS key also reviews that customer's Safety Cases, the cases raised for review.

The holder should replace manual checks with S3 event notifications on two prefixes:

* `review-cases/`
* `review-notices/`

Covering both is how EFS bucket holders make sure that no Safety Case goes unnoticed. If a client holds its own bucket, that client sets up the notifications.